Claude Opus 5.6 (`claude-opus-5-6`) writes long summaries under threshold compaction, the Messages API beta feature that summarizes older context at a token threshold. Because `max_tokens` also caps the summary, it should be at least 16,000 on this model. At the `xhigh` or `max` effort level, the limit should be at least 64,000 and the response should be streamed.